**Q: What makes a good name for things in a Claude Code plugin? Right now I've got a `utils/` folder and a `misc.md`.**

Both appear among the names to avoid, along with `temp.sh`, in the plugin-structure skill from Anthropic's plugin-dev plugin. Its naming advice has three parts. For clarity, choose descriptive names that indicate purpose, such as `api-integration-testing/` or `code-quality-checker.md`. For consistency, align names across components: if a command is `test-runner`, name the related agent `test-runner-agent`, and match skill directory names to their purpose. For length, balance brevity with clarity. Commands run 2-3 words (`review-pr`, `run-ci`), agents describe their role clearly (`code-reviewer`, `test-generator`), and skills are topic-focused (`error-handling`, `api-design`).